The Claude Console has separate pages for cache performance and for limits on the Claude API. Usage, at `platform.claude.com/spending/api-usage`, is for monitoring the cache hit rate while tuning a prompt caching strategy. Rate limits, at `platform.claude.com/spending/rate-limits`, shows the current limits. Work done in code, whether reading limits or setting workspace limits, goes through the Rate Limits API.